A sales operations manager fears her representatives will resist an automated colleague that closes deals they might have been paid for. Curative, a health insurer, handled this through pay and a division of labor after launching Gwen, its provider-contracting agent on Claude.

Curative pays its contracting team on Gwen's deals too, so people and agents share one target. The team hands Gwen cold outreach and paperwork, then takes over warm leads by phone. "People's work becomes more about the relationship and less about paperwork," said CEO Fred Turner.

Headcount went up. As of Anthropic's November 10, 2026 article, the contracting team had grown from 45 to about 55 people since Gwen launched, and each person was about 2.5 times as productive.